# Worked example: checking on your newest Message Batch

A developer has just created a Message Batch with the Claude API and wants to see its state. `GET /v1/messages/batches` lists every Message Batch in the Workspace with the most recently created first, so the newest batch is the first element of the response's `data` array.

Suppose that element is the one from Anthropic's example response:

```json
{
  "id": "msgbatch_013Zva2CMHLNnXjNJJKqJ2EF",
  "archived_at": "2024-08-20T18:37:24.100435Z",
  "cancel_initiated_at": "2024-08-20T18:37:24.100435Z",
  "created_at": "2024-08-20T18:37:24.100435Z",
  "ended_at": "2024-08-20T18:37:24.100435Z",
  "expires_at": "2024-08-20T18:37:24.100435Z",
  "processing_status": "in_progress",
  "request_counts": {
    "canceled": 10,
    "errored": 30,
    "expired": 10,
    "processing": 100,
    "succeeded": 50
  },
  "results_url": "https://api.anthropic.com/v1/messages/batches/msgbatch_013Zva2CMHLNnXjNJJKqJ2EF/results",
  "type": "message_batch"
}
```

**Identity.** The `type` is `"message_batch"`, and the `id` carries the `msgbatch_` prefix. That ID reappears inside `results_url`, just before `/results`.

**Status.** `processing_status` reads `"in_progress"`. The object also has timestamps named `created_at`, `expires_at`, `ended_at`, `cancel_initiated_at` and `archived_at`, which all share one value in this sample.

**Progress.** `request_counts` splits the requests five ways: 100 `processing`, 50 `succeeded`, 30 `errored`, 10 `canceled` and 10 `expired`. Adding them gives 200 requests, half of which are in the `processing` count.

**If the call fails instead.** An HTTP 400 response may name `claude_code_key_creator_not_member` or `organization_on_hold` in the body's `error.details.error_code`. The Claude API's general HTTP errors, which any method can return, are possible here too.